Ingrid, a release manager, wants everyone in her department on an approved range of Claude Code versions. She spots a colleague on an older build that nothing stopped, then discovers a typo in the version she entered in the company policy.

The keys involved are `requiredMinimumVersion` and `requiredMaximumVersion` in Claude Code's managed settings, the policy an organization deploys to every developer's machine. Both fail open by design: an invalid value is dropped rather than enforced. This differs from keys such as `availableModels`, which fail closed by acting as an empty allowlist until fixed.

A mistyped version limit therefore restricts nobody. Ingrid corrects the value, then runs `claude doctor` on one machine, since it lists each invalid entry with its source and field, before she pushes the policy to the rest of the department.